**Sandboxing subprocesses and capping script runs in Claude Code**

Linux users of Claude Code gained sandboxed subprocesses with PID namespace isolation in version 2.1.98, on the condition that `CLAUDE_CODE_SUBPROCESS_ENV_SCRUB` is set in the environment. A separate control from the same release restricts the number of script invocations per session; that limit is the purpose of the environment variable `CLAUDE_CODE_SCRIPT_CAPS`.